**Reading a file that Claude mentions without leaving the chat**

When Claude names a file from your working directory and you want to see it while the conversation stays on screen, Claude Code can show the two side by side. This is available in fullscreen rendering, the research preview you turn on with `/tui fullscreen`. The trigger is a click on an underlined path in the reply or on a tool call's file link. If nothing opens beside the chat, check the requirements: version v2.1.335 or newer, a git repository, 110 or more terminal columns, and a terminal other than the one integrated into VS Code.